A travel booking company has an agent that reaches its reservation system through an MCP server protected by OAuth. The developer stores a secret for that connection and would prefer that the agent authenticate under its own identity.

For Claude Managed Agents on the Claude API, workload authorization grants do this. They launched in beta on December 8, 2026, as part of agent identity. With them, an agent calls an OAuth-protected MCP server as itself, and you have no secret to store.

They fit the booking company on both counts: the caller is the agent, and the developer no longer needs to keep a secret for that call. Access has to be requested first. The developer submits the form at https://claude.com/form/workload-authorization-grants before planning to remove the stored secret.